It is release day, and Marta, a backend developer, has infrastructure changes and a new application version ready. She is unsure about the order of steps and whether she will be touching production herself. The Eksplane plugin in the Claude marketplace, made for the Eksplane AWS/EKS platform, has a `deploy` skill that applies Eksplane changes and ships an application release. It begins by previewing with the deploy scripts. Non-production changes are then applied, but production is handed to the operator rather than applied by the skill. After that, it runs the CodeBuild image build, which comes before the release. Marta therefore needs to coordinate with her operator for the production part.